**Q: I'm new to agent security. How can an agent's ability to make its own decisions be used against it?**

The opening comes from interpretation. To make decisions, an AI agent has to interpret instructions and choose how to accomplish its goals. Anthropic's Zero Trust for AI agents guide says this introduces ambiguity that attackers can exploit. An instruction that seems benign to humans might be interpreted by an agent in ways that enable very different outcomes. The guide lists this decision-making among the traits that set agentic systems apart from traditional software, which executes predefined logic.